The Settings.Delegates tag of the Zoom Mail API covers delegate access on a mailbox with four operations, as listed in the Mail reference of the Zoom plugin for Claude. The collection path lists delegates and grants new delegate access. The path ending in `{delegateEmail}` gets a specified delegate or revokes existing access.

```
GET    /emails/mailboxes/{email}/settings/delegates                  list_mailbox_delegates
POST   /emails/mailboxes/{email}/settings/delegates                  grant_mailbox_delegate
GET    /emails/mailboxes/{email}/settings/delegates/{delegateEmail}  get_mailbox_delegate
DELETE /emails/mailboxes/{email}/settings/delegates/{delegateEmail}  revoke_mailbox_delegate
```